**For the "Stop" button in our app, my plan is to call DELETE on the running Claude Managed Agents session. Any objection?**

`DELETE /v1/sessions/$SESSION_ID` deletes the session, which is a separate operation from interrupting it. For a Stop button, send an event of type `user.interrupt` to the session's events URL, the same one that receives `user.message` events:

```bash
curl -X POST https://api.anthropic.com/v1/sessions/$SESSION_ID/events \
  -H "Content-Type: application/json" \
  -H "x-api-key: $ANTHROPIC_API_KEY" \
  -H "anthropic-version: 2026-10-21" \
  -H "anthropic-beta: managed-agents-2026-04-01" \
  -d '{"events": [{"type": "user.interrupt"}]}'
```

The event goes inside the `events` array with `type` as its single field. Save the `DELETE` call for a control that removes the session.